Three values describe the addition of a service account to a workspace in the Claude API: which workspace, which service account and which role. The workspace's ID goes in the URL as `workspace_id`. The service account's tagged ID, such as `svac_01SDCCSbTxrXDpWc1phhtcfK`, goes in the JSON body as `service_account_id`, and the role to assign sits beside it as `workspace_role`. These are the path and body parameters of the beta Create Service Account Workspace Member endpoint, `POST /v1/organizations/workspaces/{workspace_id}/service_accounts`.